The competitive-brief skill in Anthropic's Marketing plugin lists secondary sources, meaning third-party material about a competitor. Review sites (G2, Capterra, TrustRadius, Product Hunt) supply customer sentiment themes. Analyst reports from Gartner, Forrester and IDC show market positioning and category placement. News coverage from TechCrunch and industry publications is used for funding, partnerships and narrative. These three are part of a longer list of secondary sources in the skill.